"Possibly related" has a stated meaning in the Office for Human Research Protections (OHRP) definition of an unanticipated problem, as given in the template of Anthropic's clinical-trial-protocol skill. It means there is a reasonable possibility that the incident, experience or outcome may have been caused by the procedures involved in the research. The same definition reads harm broadly in its criterion on greater risk, including physical, psychological, economic or social harm.